**Glossary: terms for Claude Platform user profiles**

**End customer.** A person or a company that uses Claude through your product or platform. Because you make the Claude API calls, an end customer's requests reach Anthropic under your organization.

**End user.** Someone outside your company who uses your product or service. One property of end users affects your setup: if they cannot direct or prompt the model, talk to your Anthropic account team before you create any user profiles.

**User profile.** The record that lets Anthropic distinguish one end customer's requests from your own requests and from those of your other customers. It works for an individual and for a business alike. You create one per end customer, a single time, by calling `POST /v1/user_profiles`.

**`uprof_` ID.** The identifier that comes back when a profile is created. It belongs on every request you make for that end customer. The value is opaque, so none of the details you supplied about the customer are held in it.

**`application` user profile.** The profile type for end customers who use your product. A creation request that leaves out `access_type` produces this type.

**Anthropic program.** A program such as the Cyber Verification Program. When an end customer uses one through your platform, user profiles are required for that customer's requests. The approval for the program is the end customer's own; it doesn't belong to your platform.

**Account team.** Your contacts at Anthropic for questions about user profiles. Besides the end-user question above, they can tell you whether the requirement for zero data retention (ZDR) terms covers the models you offer, and the date by which user profiles should be set up.